An office administrator at a small clinic watches staff sort incoming messages and key in details from outside documents by hand. He wonders whether the clinic's records vendor plans to help. Elation Health described three directions in Anthropic's customer story, all as work in progress. The company was exploring how Claude can help reconcile external documents and historical data to keep charts complete with less manual effort. The team was also investigating how Claude can help triage and route inbox messages more efficiently. Finally, it was working to surface proactive insights across more parts of its electronic health record (EHR), so clinicians can see relevant context without initiating a search each time. The administrator should read these as plans Elation described and not as released features.